**"Claude on Google Cloud" is a single thing as far as web search goes, right?**

Not quite. There are two offerings, and the party managing the deployment determines what the web search tool can do. Both list web search as stable.

- **Claude Models on Google Cloud (Anthropic managed)** support dynamic filtering, the feature of `web_search_20260209` and later in which Claude runs code to keep only relevant results out of a search.
- **Claude Models on Google Cloud (Google managed)** provide just the basic tool, `web_search_20250305`, with no dynamic filtering.

So check which kind you have before choosing a tool type. On a Google managed deployment, send `web_search_20250305`. On an Anthropic managed one, filtering additionally requires a Claude 4.6 or later model.